Marta manages a small IT team at a freight forwarder. She has one afternoon with the engineer who understands their old billing program, about 40,000 lines long, and wants to know how much analysis fits into it.

The README of Code Modernization, the Claude Code plugin published as `code-modernization` in the `claude-plugins-official` marketplace, gives rough times for systems of tens of thousands of lines. The `preflight` readiness check takes 3 to 4 minutes, `assess` 5 to 8, `map` 5 to 15, `extract-rules` 5 to 15, and `brief`, the written plan, about 5. Building takes longer: one module needs 15 to 30 minutes, and an uplift pilot, the first small unit moved to a newer version of the same technology, about 15.

These figures are approximate and apply to that size range. Marta's program falls inside it, so the analysis steps should leave her time to review each result with the engineer.